The Claude token counting endpoint, which estimates input tokens before a message is sent, carries no charge. Its constraint is a rate limit in requests per minute (RPM) that is set by your usage tier:

| Usage tier | RPM |
| --- | --- |
| Start | 5,000 |
| Build | 10,000 |
| Scale | 20,000 |

If these ceilings are too low for your application, you can request higher limits.